Built-in tools on Claude Platform are capabilities that Anthropic ships pre-built because many applications need them. A developer can use one instead of writing a custom tool. They fall into two categories, separated by where execution happens. Server tools, such as web search, code execution and web fetch, run on Anthropic's infrastructure. Client tools, such as memory and bash, run where the developer's code runs, although Anthropic publishes their schemas so the developer doesn't have to define them.